**Is INC-2007 in the anthropics/oncall-kit repo a real outage writeup? It reads like someone's actual Slack thread.**

No, it is invented. The file `test-fixtures/corpus/threads/INC-2007.md` in the anthropics/oncall-kit GitHub repository is labeled "FICTIONAL — test fixture" and holds a sample incident thread for a `ci-flaky-test` alert. A made-up on-call engineer first scopes the failure rate by pipeline over 6h against the previous day:

```
sum(ci.test.failures) by (pipeline)
```

Next comes a timeline check of the releases feed and merges to ci/ paths in the last 2h, then a read of one full failure log from the log store. The engineer names the root cause as a flake cluster on one runner class, applies the fix "skip + capacity note", and resolves the incident at +19m, once metrics are back to baseline.